**Q: I'm new to binder design. Does binder-gauntlet ever test the binder without its target?**

Yes, in two checks. Binder-gauntlet is a validation skill in Anthropic's anthropics/life-sciences repository. Check A2, the monomer refold, folds the binder alone and requires high pLDDT (the predictor's confidence score), above 80, and an RMSD to the designed monomer of ≲ 1–2 Å. The skill notes that ≤ 3.5 Å bound-vs-unbound is BindCraft's filter, and it wants fold-on-binding designs flagged explicitly.

Check A8, self-association, co-folds two copies of each binder. A confident homodimer is a flag, especially when it buries the face meant to bind the target. The skill's reason is that designed binders have turned out dimeric by SEC-MALS, a lab measurement.